**How should I design a JSON schema for an agent whose deploy tool takes several minutes?**

If the deploy call is async on the Claude Messages API, meaning you answer it with a `tool_result` whose `status` is `"running"` and send the outcome later, structured outputs are supported. The catch is that Claude can end its turn while the deploy is still going, so a JSON response isn't always the final answer.

You have two ways to handle that. Add a field to your schema that says whether the work has finished, and read it before acting. Or check your application's own list of running calls before treating the response as final. The API doesn't report which calls are running, so tracking them is your job anyway.